The only lawyer at a growing hardware startup has just read a damaging document produced in a supplier dispute. Short on time, he hopes his assistant will simply tell him whether the company now needs a reserve or a disclosure. The `/matter-update` skill in Anthropic's litigation-legal plugin (anthropics/claude-for-legal) does not make that call. Among the things it says it does not do is decide whether a new development warrants reserve or disclosure. Its role is to surface the question about the matter's `materiality` classification, in words like "this might push materiality — want to reclassify?", and the user answers. The plugin's README frames its outputs the same way: each is a draft for attorney review, and "A lawyer reviews, verifies, and decides." The reclassification, or an explicit `no change`, is his to give.